**Q: Is `install-agent-sandbox.sh --replace` safe? I assume it won't downgrade anything.**

It can downgrade. The script installs the Agent Sandbox controller for Claude Managed Agents sandboxes on clusters other than GKE, and `--replace` installs without looking, even over a newer release or beside a controller in another namespace.

The flag has two uses: putting the script's version in place of a controller installed with the script or with `kubectl apply`, and finishing a first run that stopped part way. A controller that Helm or another tool manages must be changed with that tool alone.

Before using it, see what is deployed:

```sh
kubectl --context CONTEXT get deployments --all-namespaces
```

Then dry-run the manifest against the cluster, and confirm that it still serves every API version that other applications use.